The spinner in a wedding-seating planner never stops, because the developer has not decided which event means "the agent is finished".

Claude Managed Agents signals this through two status events on the session stream, and one needs a closer look. `session.status_idle` carries `event.stop_reason.type`. The value `requires_action` means the session is waiting on the client, so the code keeps streaming. Any other stop reason ends the loop. `session.status_terminated` ends it as well. In the Anthropic TypeScript SDK, a labeled loop lets `break` escape from inside the `switch`:

```typescript
const stream = await client.beta.sessions.events.stream(session.id);
// send the user.message here, after the stream is open

loop: for await (const event of stream) {
  switch (event.type) {
    case "session.status_idle":
      if (event.stop_reason.type !== "requires_action") break loop;
      break;
    case "session.status_terminated":
      break loop;
  }
}
```

These calls are in the SDK's beta namespace. If the stream ends before either turn-ending status has been read, the planner reconnects and leaves the spinner running.